**If our proxy decrypts TLS, can it read MCP traffic in the tunnel?**

*Surely an intercepting forward proxy sees every MCP request and response that passes through a Claude Enterprise MCP tunnel?*

It can't read them. The forward proxy opens the outer connection, but MCP requests and responses ride inside it in a second TLS session. That inner session runs between Anthropic and `mcp-proxy`, the tunnel stack's own proxy, which is distinct from your network's forward proxy.

Inspection does expose other things. An intercepting forward proxy can read the tunnel's setup token, and if it inspects all connections, it can read the connect token and the tunnel hostnames too.